A freelance automation consultant has a text file describing an agent and wants to turn it into one her script can call. The Eval-Driven Agent Development workshop, in the GitHub repository anthropics/cwc-workshops, creates its Claude Managed Agent by piping a YAML definition to the `ant` CLI:

```
ant beta:agents create < ./resources/agent.yaml
```

The output contains an `id` and a `version`. Both are inserted as extra keys at the top of the YAML file:

```diff
+ id: agent_abc123...
+ version: 1
  name: workshop-pptx-01-polish
```

One more edit remains: `AGENT_ID` and `ENVIRONMENT_ID` must be updated in `src/create-slides.ts`. The environment's `id` comes from creating the environment out of its own YAML file, `workshop-pptx.environment.yaml`. The workshop's CLAUDE.md tells Claude to follow these steps when it is asked to set up the agent resources.